**Slow stdio startup, protocol revision, and missing skills**

A stdio Model Context Protocol (MCP) server that is launched with `npx` and takes over 3 seconds to start should have its command pointed at the installed program, followed by **Reconnect**. You should also confirm that the server, whether it runs over HTTP or stdio, supports MCP revision 2026-07-28 or a later one. Both steps address one symptom in Claude Code: skills are missing, and the connected server's `/mcp` page has no **Protocol** row.